**The session's own agent: pause it first**

The session's own agent is what you pause before you stop a sandbox by hand on a self-hosted Claude Managed Agents server. That agent can be a coordinator, and the rule holds in that case too. The pause comes ahead of every stop command, whether the server uses Docker Compose, Kubernetes or your own workers. Skipping it leaves room for a new sandbox to repeat the tool call.